# Questions and answers: reaching Claude Code cloud sessions from the CLI

Cloud sessions are Claude Code sessions that run on cloud infrastructure. Teleporting means loading one into your terminal to continue it locally. The CLI must be signed in to the same claude.ai account as the session.

**I already have Claude Code open in my terminal. Must I quit to teleport?**
No. Run `/teleport` or `/tp` in the existing CLI session, and the cloud session picker appears without a restart.

**Does `/teleport` do the same thing inside the cloud session?**
There it has another result: it gives you the `claude --teleport <session-id>` command for that session. Run that command from a checkout of the session's repository.

**Can the website supply the command?**
Yes. In the session menu at claude.ai/code, select **Open in > Terminal (copy command)**, then paste into your terminal.

**Why are the early messages missing after I teleport?**
Claude Code compacted the session, that is, it summarized earlier messages, which happens automatically in a long session. Summarized messages stay out of the terminal's copy, and Claude works from the summary. To read them, scroll up in the cloud session on claude.ai or in the Claude mobile app.

**I only want to pass the session a note produced by another command. Is teleporting necessary?**
No. Send a follow-up and pipe the text on stdin in place of the message argument:

```bash
echo "your message" | claude -p --cloud <session-id>
```

**How do I know the note was sent?**
The CLI prints `Sent to cloud session.`, followed by the session ID and a claude.ai/code link for viewing the session.